When a Zoom Probe SDK report does not match the expected schema, the indicated cause is version drift between the documentation and the package that is installed. A network diagnostic that stays incomplete has a different explanation, namely a mismatch in timeout, domain or config. Both readings come from the Probe SDK 5-Minute Preflight Runbook, found in the Zoom plugin of Anthropic's knowledge-work-plugins GitHub repository, in the step titled Fast Decision Tree.